**Q: Done steering a remote participant's camera in the Zoom Meeting SDK. How do I let go of it?**

Call `GiveUpControlRemoteCamera()` on the `IMeetingCameraHelper`. That helper controls the PTZ (Pan-Tilt-Zoom) camera of a remote participant who has granted permission, and the app gets it for a specific user from the video controller with `GetMeetingCameraHelper(userid)`. The Zoom plugin's Windows Meeting SDK guide shows the release as a single call with no arguments, made once the app has finished controlling the camera:

```cpp
// When done controlling
cameraHelper->GiveUpControlRemoteCamera();
```

It is the counterpart of `RequestControlRemoteCamera()`, the method on the same helper that asks for control.